**Showing subagent effort and memory file dates in Claude Code**

Custom agent rows in Claude Code became able to display reasoning effort alongside the model on July 18, 2026, because version 2.1.214 put the effort into the `subagentStatusLine` payload. That release also recorded an ISO timestamp in the frontmatter of memory files, the metadata block at the top of each file. The frontmatter field holding the timestamp is named `modified`.